To avoid maintaining a server, a developer at a bird-feeder camera startup put two jobs inside the agent's sandbox: the self-hosted worker process, and a monthly script that retires a stored secret and saves a fresh one. Both involve Claude API calls to move out of a Claude Managed Agents (beta) `limited` cloud sandbox.

The self-hosted worker should run on the startup's own infrastructure. Calls that save vault credentials should come from the developer's machine, CI or servers.

The monthly script carries a particular danger. From the sandbox, do not archive or delete a vault or a vault credential in order to replace it. If that call succeeds, the old vault credential can't be used again, even if the call that saves its replacement fails. The startup could be left with the old credential unusable and no new one saved.